# Self-test: Azure federation with the Claude API

These exercises cover Workload Identity Federation (WIF), in which an Azure workload exchanges an identity token for an Anthropic access token.

**1. What does a successful exchange look like when you test from an Azure resource with a managed identity?**
`POST /v1/oauth/token` answers `200`. The body contains an `access_token` prefixed with `sk-ant-oat01-` and `expires_in`, expressed in seconds.

**2. What must a federation issuer's `issuer_url` be for v2.0 Microsoft Entra tokens?**
It must match the token's `iss` claim exactly, and v2.0 tokens carry `https://login.microsoftonline.com/<TENANT_ID>/v2.0`. If the decoded `ver` claim reads `1.0`, the v1.0 setup applies instead.

**3. A teammate plans to deploy the `azure-workload-identity` mutating webhook by hand on Azure Kubernetes Service (AKS). Is that needed?**
No. Running `az aks update` with `--enable-oidc-issuer --enable-workload-identity` installs it. Only non-AKS clusters need a manual deployment. After the update, `az aks show` with `--query oidcIssuerProfile.issuerUrl -o tsv` prints the cluster's OIDC issuer URL.

**4. What does this pod lack for Entra Workload Identity?**

```yaml
apiVersion: v1
kind: Pod
metadata:
  name: inference-worker
  namespace: inference
spec:
  serviceAccountName: claude-inference
  containers:
    - name: app
      image: your-registry/inference-worker:latest
```

It lacks the label `azure.workload.identity/use: "true"`. The pod needs both the label and the annotated service account before the webhook injects `AZURE_FEDERATED_TOKEN_FILE`, `AZURE_CLIENT_ID` and `AZURE_TENANT_ID`.

**5. An AKS team wants to drop the Entra exchange. What gets registered with Anthropic?**
The cluster's OIDC issuer is registered in place of the Entra tenant. The pod then presents its Kubernetes-projected service account token directly, following WIF with Kubernetes.